Where should the browser be opened and shut in a service that has Claude check farm-equipment auction listings? The developer runs a custom request loop, and an error halfway through must not skip the shutdown.

The service uses the browser toolset, in beta in the Anthropic Python and TypeScript SDKs, without the tool runner. `MyBrowser` is its driver, a subclass of `BetaAbstractBrowserToolset20260801`. `backend` is the developer's own browser automation wrapper, and the URL policy is the check applied to `navigate`. Python scopes the driver with a `with` statement:

```python
with MyBrowser(backend, url_policy=url_policy) as browser:
    ...  # the whole loop
```

TypeScript closes it in a `finally` block:

```typescript
const browser = new MyBrowser(backend, { urlPolicy });
try {
  // the whole loop
} finally {
  await browser.close();
}
```

Every turn belongs inside that scope, because the SDK raises `ToolsetUsageError` for a call after `close`.